**Q: How does the Clinical Trial Forecast skill choose which related drugs to pull trials for, and why does it ignore the condition?**

A: The choice is recorded in `registry.pathway_interventions` of the `project.json` configuration in Anthropic's Clinical Trial Forecast skill (anthropics/life-sciences repository). It lists 5-25 registry intervention names of drugs on the same target or pathway and of direct competitors. Each entry is one drug, given as an INN (international nonproprietary name) or sponsor code and spelled as the registry lists it, never a brand name, class name or dose. The drug under test is included when it is public, and old generic drugs with huge unrelated trial footprints are left out. Their trials are pulled in any condition because phase 2 to phase 3 pairs in the class are the model's anchor.